A code reviewer at a tea-subscription company notices that the new on-demand receiver for the blend-recommendation agent passes along IDs and a key but nothing that unlocks the tasting notes saved between sessions.

Those notes live in memory stores, and in Claude Managed Agents self-hosted workers (beta on the Claude API and Claude Platform on AWS) mounting them takes the work item's per-session secret. A worker that polls with `run()` (`Run()` in Go) has that secret already. A webhook handler that claims items itself must forward it. In Python, for a claimed item `work`:

```python
await client.beta.environments.work.worker(workdir="/workspace").handle_item(
    work_id=work.id,
    environment_id=environment_id,
    session_id=work.data.id,
    environment_key=environment_key,
    work_secret=work.secret,
)
```

The TypeScript SDK takes the secret as `workSecret` on `handleItem()`, and the Go SDK takes it as `WorkSecret` on `HandleItem()`.